**Q: My import of local sessions from the Claude Compliance API crashed on a record with no workspace. I thought every session had one. Also, is `organization_uuid` our parent organization?**

Neither assumption holds. In a local session object, `workspace_id` is a string or null. When present it is a tagged ID prefixed `wrkspc_`, and it is null for sessions that are not attributed to a workspace, so your import has to accept null there. `organization_uuid` is the UUID of the child organization that the session belongs to, not the parent.

A session attributed to a workspace includes values like these:

```json
{
  "organization_uuid": "9a1e0000-0000-0000-0000-000000000000",
  "workspace_id": "wrkspc_01SvYKoWVRVHoEbwESNvzYdR"
}
```